**Concrete steps instead of bare commands**

Rather than telling an agent to "Create tests", a system prompt should say something like "Generate test file at test/path/to/file.test.ts". In the same way, "Analyze the code" is better written as "Read the file using the Read tool, then search for patterns using Grep". Both examples show the rule of giving concrete, actionable steps, which appears under Actionable Instructions in `system-prompt-design.md`, a reference file of plugin-dev's agent-development skill in anthropics/claude-plugins-official.